**Q: My Claude agent works through a queue one item at a time. I assumed it should keep everything from finished items in its history, just to be safe. Is that right?**

For a sequential workflow like that, a brief completion summary of each finished item is enough. The Claude Cookbook's compaction tutorial (November 24, 2025) uses support tickets as its example: once a ticket is done, the agent needs only a note such as ticket resolved, category and priority. The full classification result, the knowledge base search and the complete drafted response should be discarded.

Keeping those details means resending them on every later API call. The `compaction_control` parameter of the Anthropic Python SDK tool runner automates the cleanup by swapping the history for a summary after a token threshold is exceeded.